**Odd result: precision up, recall down, and the missing findings are mostly minor bugs. The prompt says "only report high-severity issues." Model is Claude Opus 4.8. Cause?**

That instruction is the probable cause. Claude Opus 4.8 might obey phrases such as "only report high-severity issues," "be conservative," or "don't nitpick" more faithfully than earlier models did. It might investigate the code just as thoroughly and identify the bugs, then leave out any finding it judges to be below the bar you stated.

The depth of investigation stays the same, but fewer investigations become reported findings, especially for lower-severity bugs. Precision typically rises under these prompts, while measured recall can fall even though the underlying bug-finding ability has improved. If you want the minor bugs back, ask for coverage or define the threshold concretely.